**If I attach a user profile ID to Claude API requests, do the prompts get saved into the profile?** I assumed it accumulates whatever the customer sends.

**Answer:** It doesn't. A user profile, the record that ties requests to one of your end customers, contains no conversation content. Two kinds of data live in it: the details that you choose to send about the end customer, and any program status or enforcement status that Anthropic sets.

One more point on the first kind: Anthropic doesn't verify the details you send. A country or name appearing in a profile is simply what your platform supplied, not something that Anthropic has confirmed.